Writing an agent's deliverable to `/tmp/output.txt` takes two namespaces in the Python SDK when the file comes from a Claude Managed Agents session (a beta feature). Listing happens under `beta`, since filtering by session needs the `managed-agents-2026-04-01` header. Downloading happens outside `beta`. A check on `files.data` skips the download when the list is empty.

```python
files = client.beta.files.list(scope_id=session.id, betas=["managed-agents-2026-04-01"])
for file in files:
    print(file.id, file.filename)

if files.data:
    content = client.files.download(files.data[0].id)
    content.write_to_file("/tmp/output.txt")
```

The listing call is `client.beta.files.list`, and the download call is `client.files.download`.